Several turns into a Claude API conversation, an application may need to give the model a new system message. Claude Platform calls the feature for this mid-conversation system messages, and it applies to the models that accept such messages. An application that uses prompt caching should read how appending one affects the cache, and one that wants turn-scoped messages must send their beta header. Both points are covered at `https://platform.claude.com/docs/en/build-with-claude/mid-conversation-system-messages.md`.